Claude Code's `/install-github-app` command works with github.com only. For GitHub Enterprise Server (GHES), a self-managed GitHub instance supported on Team and Enterprise plans, the admin setup flow on claude.ai replaces it: an Owner connects the instance once under **Organization settings > Git providers**. GitHub Actions workflows are also supported on GHES, but they are set up by hand, by adapting the example workflow `examples/claude.yml` from the `anthropics/claude-code-action` repository.